**Answering `401` and `403` challenges on a TypeScript MCP server**

A Model Context Protocol (MCP) server with OAuth has two refusals to send: `403` when the token lacks a scope such as `mcp:tools`, and `401` when the token is absent or invalid. You don't write those responses yourself in the MCP TypeScript SDK. The Express helper that sends them, after calling your token verifier for each request, is `requireBearerAuth` from `@modelcontextprotocol/express`. In this configuration from the protocol version 2026-07-28 example, `verifyAccessToken` is your own function and `MCP_SERVER_URL` is the URL clients connect to:

```typescript
requireBearerAuth({ verifier: { verifyAccessToken }, requiredScopes: ["mcp:tools"], expectedResource: MCP_SERVER_URL, resourceMetadataUrl: getOAuthProtectedResourceMetadataUrl(MCP_SERVER_URL) })
```